To bring a change to anthropics/claude-cookbooks as a pull request, a contributor works on a branch in the form `<your-name>/<feature-description>`, such as `alice/add-rag-example`. Each commit holds a single logical change, describes it clearly and cites a related issue where one applies. The command `git push -u origin your-branch-name` publishes the branch, and the PR is created in GitHub's web interface or with `gh pr create`. These steps belong to the Git workflow in the Claude Cookbooks CONTRIBUTING.md.